Lucia wants each push to main to send the claims portal to staging and back out if errors climb, with no chance of the same job touching dev or production.

With one MCP server per environment, a Claude Code step can pre-approve the staging server's three tools and nothing more:

```yaml
- name: Release to staging and roll back if it is unhealthy
  env:
    ANTHROPIC_API_KEY: ${{ secrets.ANTHROPIC_API_KEY }}
    DEPLOY_STAGING_TOKEN: ${{ secrets.DEPLOY_STAGING_TOKEN }}
  run: >
    claude -p "Release version ${{ github.sha }} of the claims portal to staging,
    then call status. If the 5xx rate on any endpoint is over 1%, roll back.
    Finish with three lines for the release notes: what you released, what status
    reported, and whether you rolled back."
    --allowedTools "mcp__deploy-staging__release,mcp__deploy-staging__status,mcp__deploy-staging__rollback"
    --permission-mode dontAsk >> release-notes.md
```

A second barrier comes from `env`. It holds `ANTHROPIC_API_KEY` and the staging token alone, so the dev and production servers receive no valid token and refuse the job.